**Q: I've administered Zendesk for years and care about macros, queues and SLA policies. Does the Zendesk MCP Bridge plugin for Claude have tools that list those?**

It has a listing tool named for each of the three, plus several more. Apart from `list_chats`, the plugin's Claude marketplace page shows eight listing tools under the prefix `C_zendesk-public-api_`:

```
C_zendesk-public-api_list_groups
C_zendesk-public-api_list_macros
C_zendesk-public-api_list_organizations
C_zendesk-public-api_list_queues
C_zendesk-public-api_list_requests
C_zendesk-public-api_list_satisfaction_ratings
C_zendesk-public-api_list_search_results
C_zendesk-public-api_list_slapolicies
```

By name, they cover groups, macros, organizations, queues, requests, satisfaction ratings, search results and SLA policies. The last one is spelled `list_slapolicies`, with no underscore between "sla" and "policies". Zendesk MCP Bridge works through your existing Zendesk account and permissions.